A fishkeeping app helps hobbyists work out why their aquarium water has turned cloudy. Claude can call functions for test-strip readings, the feeding log and filter history. The developer's worry is that a plan made before the first lookup goes stale once a reading comes back high, because the sensible second lookup depends on that number.

Interleaved thinking on the Claude API addresses this. Claude can think before its first tool call, and with interleaving it can also think between calls, reasoning about each tool result before it picks the next step.

With adaptive thinking, where Claude determines when and how much to think, interleaving is automatic. Claude Opus 5.6 (`claude-opus-5-6`) always uses adaptive thinking:

```python
thinking={"type": "adaptive"}
```

Adaptive thinking can skip thinking for a request that doesn't need it, so some responses contain no `thinking` block. Requests using legacy manual extended thinking need the `interleaved-thinking-2025-05-14` beta header instead.